**My product manager thinks `low` effort means stubby answers and `max` means essays. Is that how it played out when measured?**

It didn't in Anthropic's comparison on Claude Opus 5.5. One prompt went out at every effort level, the setting for how many tokens Claude spends on a response, and the visible reply stayed at about 400–480 tokens from `low` through `max`. The prompt asked for a recommendation in under 200 words, and that instruction set the length.

What changed was thinking. Over three runs, thinking tokens went from 14–16 at `low` to 2,958–6,427 at `max`, which is where the gap in output tokens came from. These results hold for that prompt on Claude Opus 5.5, so check your own prompts and model.